Newest settings come first when a Claude Enterprise admin asks the Plugins API who can use an organization-owned plugin. The answer includes every group's setting and the organization-wide one, if the plugin holds its own, and `target_type` can narrow it to `organization` or `rbac_group`. The call is `GET /v1/organizations/plugins/{plugin_id}/installation_settings` with `read:plugins`. Paging is automatic when Python code loops over `installation_settings.list`:

```python
client = anthropic.Anthropic()
plugin_id = "plugin_01Hq3vX8kZcN2mB7pR4tY9wL"

for setting in client.organization.plugins.installation_settings.list(plugin_id):
    print(setting.installation_preference)
```